**How much should I say when asking Claude to fix code?**

*Now that Claude has the text editor tool and can open files, can't I just write "Can you fix my code?" and let it work the rest out?*

A more specific prompt works better. When you ask Claude to fix or modify code through the text editor tool (`str_replace_based_edit_tool`, which lets it view and edit text files via the Messages API), say which files to examine or which issue to address. That context helps Claude identify the right files and make appropriate changes.

Compare the two requests. "Can you fix my code?" names no file and no symptom. "There's a syntax error in my primes.py file that prevents it from running. Can you fix it?" gives the file, the kind of bug and its effect, which makes it the better prompt.